**`--release-idle-session-min`**

`--release-idle-session-min` makes a Claude Code self-hosted runner release its session after the given number of idle minutes and then exit 0. Have the `spawn-runner` hook pass it to every on-demand runner it starts:

```bash
--release-idle-session-min 30
```

The session resumes at its user's next message, but any work it hadn't pushed is gone. For processes a session left running, hold the session. Self-hosted environments are in public beta on Team and Enterprise plans.